A union representative for call center workers hears that management is considering AI and asks whether such projects are always about cutting staff. SK Telecom (SKT) describes its own aim differently. Eric Davis, Head of AI Tech Collaboration Group at SKT, calls the company's approach "IA," for intelligence augmentation, which emphasizes enhancing human capabilities over replacing them. In Anthropic's case study on SKT's use of Claude, Davis said, "We recognized that our customer service agents are stressed, overwhelmed. We wanted human-in-the-loop technology to make their lives better." He also said, "This is not meant to replace jobs—it's meant to augment the experience." These are Davis's statements of SKT's intent. The case study credits the philosophy with helping preserve regional support, where local agents serve customers in their preferred dialects.